**We generate marketing taglines with Claude and variety across the batch matters. Will a pairwise judge notice if they all turn out alike?**

It can't. A pairwise judge works per case: it sees one input and two candidate outputs and picks the better. Cross-case mode collapse, where every output converges on one style, is visible only across the set, so this kind of judge structurally cannot detect it. Each tagline can score "better than baseline" individually while the batch as a whole becomes uniform.

Since variety matters for your app, pair the judge with a diversity metric, either programmatic or computed at the set level. That addition is needed when convergence is a real risk for the app, as it is here.